A developer at a museum, Lucía, is building a visitor guide on Google Cloud. Her wish list is mixed: visitors should be able to send photos of exhibits, answers should point back to the catalog text, and she resends the same long background material with every request.

One module of the Claude Academy course "Claude with Google Cloud's Vertex AI" gathers the topics she should read about. "Features of Claude", the sixth module, covers extended thinking, image support, citations and prompt caching. The lessons on image support and citations match her first two wishes. For the repeated material, she can study the three caching lessons, which come in this order: "Prompt caching", "Rules of prompt caching" and "Prompt caching in action". After these lessons, the "Quiz on features of Claude" closes the module.